**Which argument comes first in PHP's `MessageParam::with()`, content or role?**

*From memory it's the text, then `'user'`. Still right?*

That was the earlier order. In the Claude PHP SDK for API version `2026-10-21`, `role` leads. A positional call has two fixes: swap the two arguments, or call `with()` on the class for the role, which has no `role` parameter.

```php
// Before
MessageParam::with('Hello, Claude', 'user');

// After
UserMessageParam::with('Hello, Claude');
```

If you leave the old order in place, PHP throws `UnhandledMatchError`, and PHPStan gives no warning about it, so search for these calls yourself. The error is a `TypeError` instead when `content` is a list or `role` is an enum case.